A developer at a fitness coaching app needs to abandon the S3 bucket name he first gave the Claude Console, because **Test setup** keeps failing with "Another organization's External Storage". He clicks **Finish setup** in **Storage destinations**, expecting to enter a replacement, and finds himself working with the old name again.

That is how the button behaves for customer-owned storage in Enterprise Frontier Safeguards (EFS, in beta), the feature that keeps a workspace's Sealed Safety Data in a bucket he owns. **Finish setup** retains the AWS account and bucket name entered earlier, which suits rerunning a test after closing the dialog. A different bucket name requires a new pass through **Connect storage**. There he enters the new name, deploys the setup file the dialog provides so that the bucket has its own key and roles, and runs **Test setup**.